`agent.tool_result`, in Claude Managed Agents on Amazon Bedrock (beta), holds the result of a tool call that the service ran or ended itself. Examples are a memory tool call and a built-in tool call that was interrupted or denied. Calls routed to the sandbox normally produce `user.tool_result` instead, and that remains true when the sandbox fails to start or stops answering. Clients are not able to send either of these events.